**Will users get an organization picker when they sign in to my app with Claude? And if not, can I still keep it to my own team?**

For signing in with Claude (beta), there is no picker as long as two conditions hold: the request contains only sign-in scopes (`openid`, `email`, `profile`, `offline_access`), and it has no `connection_type`. Such a request needs no organization, so the approval page doesn't ask the person to select one. Every other kind of request, Linked billing included, does need one of the person's Claude organizations.

You can still restrict access. The app's **Who can link** setting is able to limit sign-in to members of your organization, even though the request itself requires none.